**A session that kept going proves little about its secrets**

An application that only checks whether a Claude Managed Agents (beta) session is still running can miss a credential problem. Authentication errors and downstream errors of this origin are emitted but are non-blocking, so the session carries on past them. Inspect the emitted errors to catch the failure. One cause to check when they appear is an invalid vault credential, meaning a secret that was stored without validation and failed on use.